**My agent has to call an internal service with a token. The sandbox is self-hosted. What's the supported way to give the session that secret?**

Use either MCP credentials or a host-side custom tool. Those are the routes for secrets in a self-hosted Claude Managed Agents session.

The option that looks like the natural fit, a vault `environment_variable` credential, is not yet supported on self-hosted environments. The reason is how it works: in a `cloud` environment the real secret is substituted at Anthropic-managed egress, as traffic leaves the container. With `config.type: "self_hosted"`, outbound traffic leaves through your own network, which gives Anthropic no point at which to make that substitution.